**`scope.split(' ')` in Zoom User OAuth**

`scope.split(' ')` converts the scope string from a Zoom User OAuth token exchange into an array of individual permissions. The partner-built Zoom plugin's OAuth scopes-architecture guide, kept in Anthropic's knowledge-work-plugins GitHub repository, states that User OAuth returns the granted scopes in the `scope` field during the token exchange. Scopes are the strings Zoom uses to limit API access, and splitting on spaces yields one entry for each.

```javascript
// User OAuth: scopes returned during token exchange
const { access_token, scope } = tokenResponse.data;
console.log('Granted scopes:', scope.split(' ')); // ['meeting:read', 'user:read', ...]
```